**Q: We're on a seat-based Claude Enterprise plan. I figured `list_amount` would show the full sticker price of everything a project used, seats included. Right?**

Only partly. `list_amount` in a Usage and Cost Analytics API cost row is the cost at list prices, but on a seat-based Enterprise plan it leaves out usage that seats cover. So does `amount`, the cost after discounts and before any credits. Neither field reflects seat-covered usage.

In the beta report by claude.ai project and project tag, a row might show a `list_amount` of `"96000.000000"` and an `amount` of `"86400.000000"`. Those strings are in cents, so they mean $960.00 USD at list prices and $864.00 USD after discounts.